A secondhand marketplace already uses Claude Haiku 5.5 to suggest titles for new listings. Sellers post all day, and the developer wants each suggestion to come back sooner and cost less without moving to another model.

The setting to change is effort, which is Claude Haiku 5.5's main control for speed and cost. In a Messages API request it goes inside `output_config`, and `low` is both the cheapest and the fastest level. With the Anthropic Python SDK:

```python
client = anthropic.Anthropic()

message = client.messages.create(
    model="claude-haiku-5-5",
    max_tokens=1024,
    output_config={"effort": "low"},
    messages=[
        {
            "role": "user",
            "content": "Suggest a short listing title for: oak desk, two drawers, light scratches.",
        }
    ],
)
```

The line `output_config={"effort": "low"}` is the only addition that this change requires. One setting addresses both of the developer's goals, speed and cost.